# Comparing the two project tag endpoints in the Claude API (beta)

The beta organization part of the Claude API includes two endpoints for a project's tags. Both use one path, which identifies the project through the `{claude_project_id}` placeholder. The HTTP method decides which operation runs.

| | Get Project Tags | Update Project Tags |
|---|---|---|
| Method | `GET` | `POST` |
| Path | `/v1/organizations/apps/projects/{claude_project_id}/tags` | `/v1/organizations/apps/projects/{claude_project_id}/tags` |
| Purpose | Retrieve a project's tags | Set or remove a project's tags |
| Status | Beta | Beta |

Get Project Tags is the read operation. A `GET` request to the path retrieves the tags belonging to the project named in it.

Update Project Tags is the write operation, and it covers two kinds of change: setting tags and removing them. Removal therefore goes through the same `POST` endpoint as setting a value.

An update is applied as a merge. The changes in the request are combined with the tags that the project already has, rather than replacing the whole set. A tag's key is the name under which its value is held, and any key that the request leaves unnamed keeps its value. Leaving a key out of an update is consequently not a way to remove that tag, since the omitted key's value survives the call.

Anthropic's reference page for both endpoints is titled "Tags" and is at `https://platform.claude.com/docs/en/api/beta/organization/apps/projects/tags`.